**Q: Has Claude found serious bugs in real code? How many?**

Anthropic reports that Claude Opus found 500+ high-severity vulnerabilities that had survived decades of scrutiny and automated analysis. The figure appears on Anthropic's cybersecurity solutions page on claude.com, where it is attributed to Claude Opus with no version number attached. Two qualifiers matter when quoting it. The count refers to high-severity vulnerabilities, and these were flaws that had stayed in place through decades of scrutiny and automated analysis before Claude Opus found them. The number is Anthropic's own claim.